**A gap in the chart's network policies**

`cma-sandboxes`, the Helm chart that starts a Kubernetes pod for each Claude Managed Agents (beta) session, places sandboxes behind network policies. Those policies leave one area uncovered: the ports that the cluster's own nodes listen on. The gap exists on every cluster, including GKE and Amazon EKS, in both the default egress mode and `fqdnGke`. Isolating the nodes is the operator's job, and the chart's install guide on GitHub covers it under "Node isolation you own".